Clinical trial protocol analysis is the third starter project in Anthropic's Enterprise AI Transformation Guide for Life Sciences. As the guide describes it, Claude ingests full protocols, cross-references them against guidance, flags inconsistencies, and produces structured summaries with cited protocol sections for reviewer validation. The guide calls this a low-risk way to move faster because a human validates every finding.